**Client-side refusal fallback in Go: which pieces do I need?**

*My platform isn't one where server-side fallbacks are documented, but I still want a backup when Claude Fable 5.2 refuses. Do I have to write the whole thing myself?*

The Anthropic Go SDK ships middleware for this in `lib/betafallback`. It is meant for platforms other than the Claude API and Claude Models on Google Cloud (Anthropic managed), the two where the beta server-side `Fallbacks` parameter is documented. You register it as an option, with `...` standing for its arguments:

```go
option.WithMiddleware(betafallback.BetaRefusalFallbackMiddleware(...))
```

Per-conversation state is supplied separately:

```go
betafallback.WithBetaFallbackState(&betafallback.BetaFallbackState{})
```

With a `bedrock.With...` or `vertex.With...` option, the middleware must go to `anthropic.NewClient` before that option.